**Q: New to this. What do I have to set up before running the orchestrator-workers example from the Claude Cookbook?**

Three things are needed for the recipe published on December 19, 2024, which has one LLM plan subtasks and worker LLMs complete them. You need Python 3.9 or higher, the Anthropic Python SDK, and an Anthropic API key stored in an environment variable named `ANTHROPIC_API_KEY`:

```bash
pip install anthropic
export ANTHROPIC_API_KEY='your-key'
```

Replace `your-key` with your actual key. The recipe's helper functions read that variable from the environment to authenticate. A basic understanding of prompt engineering and familiarity with Python classes and type hints are also listed as prerequisites.